**How do I get a file that Claude's code execution produced back onto my machine?**

*I had the code execution tool generate an output file through the Claude API. I have its ID. Which call gives me the actual contents?*

Use the Download File endpoint, `GET /v1/files/{file_id}/content`. Put the file's ID in the path and the response is the file's content:

```bash
curl https://api.anthropic.com/v1/files/$FILE_ID/content \
    -H 'anthropic-version: 2026-10-21' \
    -H "Authorization: Bearer $ANTHROPIC_API_KEY"
```

One restriction applies. The Claude API lets you download only files that a tool generated, and the code execution tool is one such tool, so your file qualifies. A file marked `downloadable: false` is refused with HTTP 400 and the error code `file_not_downloadable`.